`ArgumentNullException`, `AnthropicInvalidDataException` and `KeyNotFoundException` each have a set role in the Anthropic C# SDK's style notes (CLAUDE.md). Public entry points throw the first to guard reference arguments, and past that boundary, values declared non-nullable need no re-checking. The second, with a descriptive message, covers data that proves absent or malformed at runtime, such as API payloads, raw JSON or URI segments, in place of a null reference exception. The third belongs to keyed lookups, which come as a pair: `TryGetX` returns `null`/`false`, and `GetX` throws `KeyNotFoundException` via the `Try` variant.